Before launch, a product lead reviews an assistant that manages a bakery's listings on marketplace sites: it reads customer comments, edits prices, and publishes updates. In testing everything ran against mock pages the team wrote, so nobody has asked what changes once strangers write the text on screen.

The assistant uses the browser use tool on Claude Platform (`browser_toolset_20260801`), with which Claude reads and acts on live webpages. Two consequences follow. First, everything a page supplies is untrusted input, and that includes the comments Claude reads. Second, the actions Claude takes can have real effects: a price edit submitted on the live marketplace is an actual price edit.

Anthropic advises reviewing the tool's security considerations before deploying. The bakery app's own code runs every call against its own browser automation, and nothing runs on Anthropic's side.